**I'm new to this. I unpacked my self-hosted Claude Managed Agents release archive, but there's no `compose` folder anywhere in it. Did I unpack it wrong?**

A missing `compose` directory tells you that the archive contains an earlier release of self-hosted Claude Managed Agents. The commands in the current Docker Compose quickstart, which runs the server, its PostgreSQL database, and the sandbox workers on one machine, don't match that earlier release. Contact your Anthropic account team and ask for the current release, then follow the quickstart with that archive. If you already have a deployment running on the earlier release and want to move it forward, use Anthropic's upgrade instructions, titled "Upgrade self-hosted Claude Managed Agents".